Defining a database table for customers' key and bucket settings, a backend developer named Sofia needs to know which columns to create and how to tie each row to the right customer of Claude on Google Cloud's Agent Platform.

The Claude API returns these settings as the Google-managed data controls object from `GET /v1/user_profiles/{user_profile_id}/providers/google/data_controls`. The endpoint is in beta and requires `google-managed-data-controls-2026-09-01` in the `anthropic-beta` header. The object has six top-level fields:

- `type`: always `google_managed_data_controls`.
- `bucket_label_value`: the label value that every bucket set up for the profile must have; it never changes.
- `cmek`: the customer-managed encryption key control.
- `storage`: the customer-owned storage control.
- `updated_at`: an RFC 3339 timestamp.
- `user_profile_id`: the ID (`uprof_...`) of the user profile that the controls belong to.

Every user profile has one such object, so Sofia keys her table on `user_profile_id`.